Customers reading a proposal look for evidence that the vendor understood the job, and most proposals fail that test in their first paragraph, in the view of Anthropic's Small Business plugin. Its remedy is a short restatement, two or three sentences long, of the need as the customer phrased it, taken from what was learned during discovery. The plugin's proposal-builder skill places this restatement directly after the header under the title "What you asked for".